`/macro-rates`, the macro and rates dashboard command in the LSEG Financial Analytics Plugin, maps the user's chosen country to a currency as part of gathering input. It lists four pairs: US to USD, DE to EUR, GB to GBP and JP to JPY. The currency matters later in the workflow, because the command has Claude look up the inflation curve by currency when it decomposes real rates.